A gap between the Claude API and the typed surface of the beta Anthropic Rust SDK can appear in three places, and each place has its own workaround. If the gap is in the request, attach the unknown parameter to the params with `extra_field()`. If it is in the reply, convert the message to JSON with `serde_json::to_value(&message)?` and look the field up by name. If a whole endpoint has no SDK method, call it through the client's HTTP methods, such as `get()` or `post()`.